# Glossary: terms used with Resumable Messages on Claude Platform

**Beta header.** The value `resumption-2026-10-08` turns on Resumable Messages. As a beta feature, it is provided under the customer's agreement with Anthropic, for example the Commercial Terms of Service, along with the Beta Services section of the Service Specific Terms. Once a request enables it, the Resumable Messages rules take precedence over the steps that other features prescribe for the same stop.

**Resumption token.** A value that a stopped response can return and that a resuming request sends back to continue the turn. It stays valid for 24 hours, counted from the response that returned it.

**`available_on_other_model` token.** A kind of token with a far shorter life, which ends after 5 minutes.

**Server timeout.** The length of time that the Claude API works on a single request. The default is 60 minutes.

**`server_timeout_minutes`.** The top-level request field that shortens the server timeout. It accepts an integer from 15 to 60, and the request must carry the beta header. This fragment of a request body sets 45 minutes:

```json
{
  "server_timeout_minutes": 45
}
```

**`stop_details`.** The part of a response that holds the `resumption` field. Java and PHP SDK code reads it as `stopDetails`, while C# and Go SDK code reads it as `StopDetails`.

**`unavailable`.** The type of the `resumption` field when a response stops at `max_tokens`, `server_timeout` or `pause_turn` without a token. The C# and Go SDKs name that field `Resumption`.